**Q: Can our security team actually use Mythos 5 yet, or is it only announced?**

That depends on your plan. On August 21, 2026, Anthropic announced that Claude Mythos 5 was available in Claude Security for security teams on Claude Enterprise plans. The release was a public beta, and the changelog entry carried a Beta label. If your team is on a Claude Enterprise plan, the announcement said you could use Mythos 5 inside Claude Security. Enterprise was the only account type listed on the entry, and the department it was filed under was Security. Access through partners' cyber defense tools was a separate matter, which Anthropic described at the time as coming soon.